**All I get from the Claude token exchange is `401` and "Authentication failed". No detail at all. Where's the real reason?**

It's in the Claude Console. When a Workload Identity Federation (WIF) exchange at `POST /v1/oauth/token` fails, the response can be an opaque `401` `authentication_error` whose message is just `Authentication failed`. To see the deny reason, open the authentication history page at `platform.claude.com/keys/workload-identity?tab=history`.

For a Google Cloud workload, also decode the identity token you sent and compare its `iss`, `aud` and `email` claims with what you configured. On the Google side, the cause seen most often is a token lacking the `email` claim, which you fix by requesting it with `format=full`.